Two weeks in, Kwame's Claude Code channel is lively, but the same questions keep coming back and he is still the only one who answers them. He wants to know what comes next.

The second half of the thirty-day playbook in Anthropic's Claude Code champion kit covers this stage, and he can adjust it to fit his team. During Week 3, Kwame offers two or three short pairing sessions and gathers the most common questions and answers into a pinned FAQ message. He looks for repeat usage, meaning the same colleagues come back instead of trying once and stopping. During Week 4, he identifies a second champion and gives his lead or administrator a brief summary of what is working and what is not. Success shows when other people are answering the channel's questions.